New hires at a hotel group are supposed to get a welcome handbook and a slide deck from an onboarding bot. The developer saves Claude's reply with a `.docx` extension, and the result will not open as a Word document.

The reply does not contain the document. When Agent Skills make Excel, PowerPoint, PDF or Word files, they do so during code execution, and the Claude Messages API response points to each one with a `file_id` inside the code-execution tool result blocks. A handbook plus a deck means two IDs.

Fetching the content is a second step that must go through the Files API. The bot should collect every `file_id`, then call `client.files.download(file_id=file_id)` in the Python SDK once per file. After that it can save the documents locally or process them further.